**Is there a REST endpoint I can poll to see how my Claude Managed Agents workflow runs are doing, or do I have to register something first?**

No endpoint lists runs. In Claude Managed Agents (beta), a dynamic workflow run is work with many pieces that the agent starts inside a session, and you follow it through that session's events. Two SDK calls on the one session cover it: `client.beta.sessions.events.stream(session.id)` reads events, and `client.beta.sessions.events.send(session.id, ...)` posts them. Open the stream first, and send the task as a `user.message` afterwards. In Python:

```python
with client.beta.sessions.events.stream(session.id) as stream:
    client.beta.sessions.events.send(
        session.id,
        events=[{"type": "user.message", "content": [{"type": "text", "text": task}]}],
    )
    for event in stream:
        print(event.type)
```

The same `send` call later carries your custom tool results. The SDK adds the `managed-agents-2026-04-01` beta header to these calls automatically.